**Auto mode in Code Mode: prompts after you approve code yourself**

Auto mode in Claude Code uses a classifier, and in a Code Mode session that classifier reviews the code rather than each tool call. Code Mode is the experimental, off-by-default feature in which Claude writes JavaScript that makes tool calls. When the classifier blocks repeatedly and you then approve a piece of code yourself, Claude Code can ask for your permission on tool calls inside it. Those questions can also cover calls in earlier code that is still running.